**Uploading a local file to the Claude API from a shell**

Someone with an API key in the environment variable `ANTHROPIC_API_KEY` and a file on disk can upload that file to the Claude API with one curl command. The key goes into an `Authorization: Bearer` header, and the file goes into a multipart form field called `file`. The request targets the Upload File endpoint, `POST /v1/files`, on the host `api.anthropic.com`:

```bash
curl https://api.anthropic.com/v1/files \
    -H 'Content-Type: multipart/form-data' \
    -H 'anthropic-version: 2026-10-21' \
    -H "Authorization: Bearer $ANTHROPIC_API_KEY" \
    -F 'file=@/path/to/file'
```